A teacher who has already produced or discussed an English language arts lesson with Claude should not have to supply it a second time before it is split into proficiency tiers, so Claude is told to work from that earlier lesson directly. This case is Scenario A, one of four starting situations. The other three are an uploaded lesson (B), a lesson linked by URL (B2) and no lesson at all (C). The scenarios are defined in `references/ela.md` of Anthropic's `k12-lesson-differentiation` skill.